**How to prepare the Claude Tag gateway sample for production**

The Claude Tag Custom Gateway sample (anthropics/claude-tag-wif-gateway-sample) is not a supported product and is meant to be adapted and reviewed before production use. Its README sets out a minimum.

1. Terminate TLS in front of the gateway.
2. Add rate limiting.
3. Ship the authorization log somewhere you can search it.
4. Set the key age limit (`MAX_KEY_AGE_SECONDS` in `gateway/constants.py`), which caps how long fetched signing keys are trusted, to suit your own risk.
5. Pin the container base image by digest.
6. Consider hash-pinned installs. `requirements.txt` pins dependencies exactly, and `requirements.lock.txt` pins the full dependency tree with hashes:

```bash
pip install --require-hashes -r requirements.lock.txt
```

7. Run your own security review.

While adapting the code, keep secrets out of the config file. The sample's config names environment variables, and downstream credentials come from those variables. No manual secret comparison exists in the code, because the JWT library handles all claim comparisons on signature-verified data. Should you add a shared-secret check, an extra header for example, compare it with `hmac.compare_digest` and not `==`.

Validate query strings in each downstream service, since the gateway does not read or check them. It passes the query along as received, preserving repeated names, order and encoding, and percent-encodes only characters that a URL cannot carry.

Check whether any proxied API uses ":" in its paths, for example in `resource:action` method names. The gateway rejects that character unless you remove `":"` from the rejection list in `sanitize_downstream_path` in `gateway/main.py`. Removing it accepts a traversal risk on any upstream that strips a colon suffix, so leave the list alone unless no such server can be behind the gateway.